Four components come bundled in the Convex plugin for Claude Code. The first is a set of Convex skills. The second is convex-expert, a subagent whose job is writing code. A runtime-error monitor is the third piece, and MCP access rounds out the package. Convex makes the plugin and lists it in the Claude plugin marketplace on claude.com.